In the body of `POST https://api.anthropic.com/v1/sessions`, `vault_ids` takes an array of vault IDs, strings such as `"vlt_abc123"`. A vault listed there is attached to the new Claude Managed Agents session and contains the credentials for the URL of the MCP server that the session's agent declared. The field belongs to the session request, not to the agent request. Managed Agents is a beta feature, so the call carries `anthropic-beta: managed-agents-2026-04-01`.

```json
{
  "agent": "agent_abc123",
  "environment_id": "env_abc123",
  "async_tools": { "type": "enabled" },
  "vault_ids": ["vlt_abc123"]
}
```